`$.fs.list` is the call Claude Code's privacy mod uses to walk each script name's components from the working directory when checking scripts for the user's email address. The hook runs before any approval, so it follows no link its walk sees and reads a plain file only if no component is a link. A link swapped in between by a process already writing the folder isn't covered. A file that cannot be read (missing, over 4 MiB, a network path) holds nothing, and the call goes on. One the engine could not hold as its rules checked it (`UNHELD`, `RULES_MOVED`) is refused.